Not every request to Claude Code triggers the same sequence of work. Asking how a codebase is organized may end once enough context is gathered, whereas a refactor may call for a lot of verification, and a bug fix goes round context, action and verification again and again. Claude picks each next step from what it just learned, which lets it string dozens of actions together and course-correct. This adaptive behavior is a property of the agentic loop.